**Sending Claude back when a Skill's result fails its check**

An Agent Skill's step-by-step instructions can tell Claude where to resume if the finished work falls short. A filled PDF form that fails output verification returns Claude to Step 2, where field values are mapped. A research summary with incomplete citations returns it to Step 3, where claims are cross-referenced:

```markdown
**Step 5: Verify citations**

Check that every claim references the correct source document. If citations are incomplete, return to Step 3.
```

In both examples, the return instruction is part of the workflow's final verification step.